# Change Request: Link Google Cloud Project for the Red Team to Our Anthropic Organization

**Summary.** The red team now uses Claude in a second Google Cloud project and needs the Anthropic programs that apply in its first one. Linking proves to Anthropic that we administer the project, so that our programs can apply there.

**Scope.** Only the red team's project is included. Programs that we are already approved for can apply as soon as an account is linked, so projects that shouldn't have them remain unlinked.

**Gate: data retention.** We contact our Anthropic account team before linking if any answer is yes.

| Question | Answer |
| --- | --- |
| Does the project already have zero data retention (ZDR)? | No |
| Does it have a data retention exemption? | No |
| Do we offer end customers ZDR? | No |

**Implementation.**
1. Complete the step that opens setup, the check for reasons to wait.
2. Enter the project's ID in the Verification Portal, where organizations request Anthropic's programs.
3. Have a project admin run the short setup in Google Cloud.
4. Let the portal check the result.
5. Because we are approved for the Cyber Verification Program, open its page in the portal and turn on access levels for this project under **Access on linked accounts**. They are set separately for each linked AWS account or Google Cloud project.

**Notes for the reviewer.** The portal can ask for billing details before step 5, and the change can take some time to reach the project. Organizations with Enterprise Frontier Safeguards (EFS) should first read "Use the Cyber Verification Program with Enterprise Frontier Safeguards", because some platforms need different steps.